While reviewing a trainee's pull request for a chess-coaching app on Android, Hana noticed a shortcut. The trainee had created one long-lasting access token for Zoom video sessions and saved it in a config file so that testing would go faster.

Hana sent it back with guidance from the Video SDK Android reference in the partner-built Zoom plugin, found in Anthropic's knowledge-work-plugins repository. It lists `VIDEO_SDK_TOKEN` under runtime-only values and says it "should be short-lived and generated server-side." A long-lived token stored in a file is neither runtime-only nor short-lived. Server-side generation also matches the reference's handling of `ZOOM_VIDEO_SDK_SECRET`, the server-only value used for token/JWT signing.

The fix is to remove the saved token, have the backend generate a short-lived one, and let the Android app fetch it at runtime from the URL in `VIDEO_SDK_TOKEN_ENDPOINT`.